`default_config` is an object on `agent_toolset_20260401`, the built-in toolset of Claude Managed Agents (beta). It sets the baseline for every tool in the set, and per-tool `configs` entries override that baseline. Setting `default_config.enabled` to `false` starts with everything off, after which individual entries enable the tools you need:

```json
{
  "type": "agent_toolset_20260401",
  "default_config": { "enabled": false },
  "configs": [
    { "name": "bash", "enabled": true },
    { "name": "read", "enabled": true },
    { "name": "write", "enabled": true }
  ]
}
```